The onboarding notes for a choir-arrangement tool tell new engineers that each agent run is "fire and forget, nothing sticks around afterward." A reviewer asks whether that sentence is accurate.

It needs correcting. The tool is built on Claude Managed Agents (beta), where a session is a stateful resource. Its transcript persists until you delete it, so a team that wants old runs gone has to delete them deliberately.

The notes should also state the retention terms exactly. Managed Agents is not eligible for zero data retention (ZDR). There is a single exception, which is self-hosted Managed Agents under Legacy ZDR. Both conditions belong to that exception, so running workers on your own machines doesn't qualify by itself. A corrected line could read: "Transcripts stay until we delete them, and ZDR applies only to self-hosted setups under Legacy ZDR."